Consider a shell tool in your application that runs an echo command for Claude. Whatever Claude passed in returns as a client-side tool result, and on Claude Platform any URL in that result is fetchable under the default settings, although Claude wrote it. Printed program output and error text that quotes Claude's input behave the same way. To keep such results from qualifying as a place URLs may come from, configure the web fetch tool's optional `url_sources` parameter.